Process Description, in Claude Academy's AI Fluency Framework, is the practice of guiding how Claude should approach or think about a task. It includes naming any specific methods, frameworks or steps that Claude should follow. It is one of three parts of the Description competency, next to Product Description, which specifies the output, and Performance Description, which specifies how Claude engages with the person.